**What to do with an unrecognized `key_hash` when keys are stored locally**

Suppose a verifier keeps its own copy of the public keys for an Access Transparency transparency log, the beta event record in Anthropic's Compliance API, and a checkpoint arrives with a signature whose 4-byte `key_hash` selector matches none of them. Since signing keys can be rotated or added, the verifier refreshes its copy at that point. Downloading the keys at each run is the other permitted approach. Either way, the keys come from `GET /v1/compliance/transparency_log/keys`:

```bash
curl --fail-with-body -sS \
  "https://api.anthropic.com/v1/compliance/transparency_log/keys" \
  -H "x-api-key: $ANTHROPIC_COMPLIANCE_ACCESS_KEY" \
  -H "anthropic-version: 2026-10-21"
```